Startup time in an embedding-based tool search for Claude suffers if the application computes its embeddings again whenever a session begins. That repeated work can be avoided by writing the embeddings to a cache on disk and reusing them later. The Claude Cookbook recipe "Tool search with embeddings" (November 24, 2025) lists this improvement among its next steps under the name "Persist embeddings".